Workspaces separate traffic by zero data retention (ZDR) eligibility on the Claude API, Claude Platform on AWS, and Claude Models on Google Cloud (Anthropic managed). An organization admin creates one workspace for your customers ("end customers") who are eligible and another for those who aren't, then turns on 30-day retention in the second. The Default Workspace isn't to be used for either group. On the Claude API, every user whose organization role allows API access can use it.